The **Add** button under **Claude's access** on a workspace's or channel's page attaches a Claude Tag bundle, a set of access for Claude in Slack, to that place. Open the page on the **Channels** tab, select **Add**, choose **Bundle**, and pick the bundle. On a public channel, the bundle's access goes to anyone who joins, so elevated credentials belong in private channels.